**Clean output only: the target of the course's evaluation example**

A response containing nothing but a piece of Python, a JSON configuration file or a regular expression, with no added explanation, no header and no footer, is the standard that one teaching prompt for the Claude API has to meet. The tasks it handles are all AWS use cases. This is the example prompt that Claude Academy's "Building with the Claude API" course puts under evaluation when it demonstrates how to build a custom prompt evaluation workflow.